Webhook subscriptions give an application built on Claude Managed Agents a way to be told about major state changes in a session, with no polling. A session is a long-running interaction with an agent. Webhooks work alongside the session's SSE (server-sent events) stream, which carries most of the real-time interaction, while the webhook reports larger shifts such as a session going idle or terminating. The feature is in beta on the Claude API and on Claude Platform on AWS.